**Q: I'm not typing my bank password into a chatbot. Isn't that what Claude's Personal Finance requires?**

It isn't. Personal Finance (in beta on Pro, Max, and Ultra plans in the US) reaches your bank through Plaid, a network that connects apps to banks. You sign in to the bank through Plaid, so Claude doesn't ask for your bank password and doesn't see it. Do know that connecting Plaid is how you give permission to share certain data with Claude, such as balances and transactions for the accounts you pick. If you change your mind, there are two ways to cut off access: unlink the bank in Personal Finance, after which Claude stops reading it, or disconnect Claude at my.plaid.com, Plaid's own site for your connections.